**Q: If TAMKO hooked Claude up to its company systems, doesn't that mean any employee can pull up anything through Claude?**

No. TAMKO Building Products set up its connections so that Claude sees only what each employee can already see. Someone using Claude gets access through it to the same information they already had, and nothing beyond that.

As for what is connected, Anthropic's customer story on TAMKO lists SAP, Salesforce, plant historians (the systems that record sensor data from the plants) and 47,000 documents. The roofing manufacturer linked these to Claude through six enterprise integrations built on MCP, the Model Context Protocol. CEO David Humphreys said TAMKO first built the connections one plant at a time, found that would take too long, and built six shared connections for the whole company instead.